A vintage-clothing seller queues up eight listing requests in a shop-management app, then spots that the agent is pricing everything in the wrong currency. The app sends the text "please stop", which lands ninth in line.

Ordinary user events in Claude Managed Agents wait their turn: the server queues them and processes them in order. The event built for this moment is `user.interrupt`. It jumps ahead of any pending user messages and forces the session into `idle`:

```ts
await client.beta.sessions.events.send(sessionId, {
  events: [{ type: 'user.interrupt' }],
});
```

This TypeScript call has one exception. While the session is paused at its budget (`stop_reason: budget_reached`), the interrupt is accepted and ignored. Otherwise the agent halts mid-task, and the app can send a follow-up message naming the correct currency.